# Review Comments on a Hillclimb Setup Commit

This commit prepares a repository for `/claude-api hillclimb`, the workflow that edits a Claude-powered app round by round and scores each edit against a fixed eval. The author's notes read:

```text
Scope: whatever moves the target
Off-limits: (blank)
Harness paths: evals/run.py
```

**Comment 1: the harness list is incomplete.** The harness is the code that produces the score: the runner script, the grader, and any file the eval command executes. `evals/grader.py` belongs here too. Record all of them in `_state.json` under `harness_paths`, relative to the repository root. The gate only notices changes in files that it digests, so an edit to the unlisted grader would pass unseen.

**Comment 2: know what the gate does.** If a listed file has changed since the user last ran the runner with `--approve-harness`, the runner refuses to start. Passing that flag is how the user accepts the harness as it stands. The aim is that an unreviewed edit shows up as a stopped round instead of a silently different eval. The gate detects changes; the boundary itself is the session allowlist for the runner command.

**Comment 3: the open scope is acceptable.** Scope defines what is edited each round. The narrower choices are the system prompt, one skill or instruction file, tool descriptions, model choice or API parameters (`effort`, `thinking`, `max_tokens`), and the agent loop or harness code. "Whatever moves the target" covers all of them.

**Comment 4: fill in the off-limits line.** A wide scope does not remove the need for this list, because almost every app has something on it. Common entries are a compliance disclaimer, a tone requirement, or a contractually required tool. The list is a hard constraint: its items stay untouched even when changing them looks helpful.